Yusuf is gating features in an incident-response product. His draft logic treats the access levels as a ladder, so that a customer holding the first letter automatically unlocks the other two, and it throws an error on any unfamiliar letter.

Both choices conflict with how `programs.cyber.tiers` works on the Claude API's beta `BetaUserProfile`. The map holds the tiers of Anthropic's Cyber Verification Program, keyed `a` (Specialized Access), `b` (Red Team Access) and `c` (Defense Access). No tier implies another. A feature that depends on Defense Access should read the status under key `c` and disregard `a` and `b`.

Anthropic may add tiers, so Yusuf's code should ignore keys it doesn't recognize. He should read tiers from a retrieved profile, because the list of user profiles returns `{}`. `programs` is present when the request sends no user-profiles beta header.